The job-post-builder skill's interview guide reference, in Anthropic's small-business plugin, offers three stems for behavioral questions: "Tell me about a time you...", "Describe a moment when you had to..." and "Walk me through how you...". It also lists four follow-up probes, any of which an interviewer can use to go deeper: "What was the outcome?", "What would you do differently?", "Who else was involved and what was your specific role?" and "What was the hardest part?"